A contractor backed out the day after Tom, an engineering manager, asked him to join the team's Anthropic organization. Tom wants to withdraw the request from his Go admin script, and he has spent ten minutes hunting for an options struct to pass.

There is none to find. In the Anthropic Go SDK, the beta method `client.Beta.Organization.Invites.Delete` takes only the context and the invite ID string. It deletes the organization invite with DELETE /v1/organizations/invites/{invite_id} and returns `*anthropic.BetaOrganizationInviteDeleteResponse` along with an `error`. `Invites.Get` has the same two arguments and also takes no params struct, so Tom can check the invite first with the same ID:

```go
invite, err := client.Beta.Organization.Invites.Get(ctx, inviteID)

deleted, err := client.Beta.Organization.Invites.Delete(ctx, inviteID)
```

In this code `client` is the SDK client and `ctx` is a `context.Context`.